Cache diagnostics, which pinpoints where a cached prompt prefix diverged between consecutive requests, is stable on both the Claude API and Claude Models on Google Cloud (Anthropic managed). Supported models by family:

- **Haiku:** `claude-haiku-4-5-20251001`, `claude-haiku-5-5`
- **Sonnet:** `claude-sonnet-4-6`, `claude-sonnet-5`, `claude-sonnet-5-5`, `claude-sonnet-5-6`
- **Opus:** `claude-opus-4-5-20251101`, `claude-opus-4-6`, `claude-opus-4-7`, `claude-opus-4-8`, `claude-opus-5`, `claude-opus-5-5`, `claude-opus-5-6`
- **Mythos:** `claude-mythos-preview`, `claude-mythos-5`, `claude-mythos-5-1`, `claude-mythos-5-2`
- **Fable:** `claude-fable-5`, `claude-fable-5-1`, `claude-fable-5-2`